**Q: Some of our members have Chat and Cowork unified switched on. Where does their plugin usage show up in the analytics types?**

Look at `BetaAnalyticsPluginChatCoworkUnifiedMetrics`. In the Claude platform's beta organization Analytics API, that object reports a plugin's use in Cowork sessions recorded while members had Chat and Cowork unified turned on. Chat and Cowork unified is the mode that brings Cowork's features inside claude.ai chat. Although the type name contains the word `Chat`, the object is defined in terms of Cowork sessions. It is a separate type from `BetaAnalyticsPluginCoworkMetrics`, which holds Cowork activity metrics for a single plugin on a given day.